"Flag anything important" is the whole reporting rule in a review bot for a chess-tournament pairing program. Its maintainer has no time to build a second stage, so one request to Claude Opus 4.8 has to find problems and also decide which to mention. He cannot tell whether a tiebreak shown in the wrong order counts as important, and the prompt does not say.

When Claude Opus 4.8 self-filters in a single pass, the reporting threshold should be concrete. A qualitative term like "important" leaves the bar undefined. This wording defines it:

```text
report any bugs that could cause incorrect behavior, a test failure, or a misleading result; only omit nits like pure style or naming preferences.
```

Under that rule the tiebreak bug gets reported as a misleading result, while a complaint about a variable called `tmp` is left out as a naming preference.